An architecture practice runs on Macs managed with configuration profiles. Its administrator, Wen, needs Claude on those Macs to use the office proxy even when an architect has other settings in macOS.

For Claude Desktop on 3P on macOS, the proxy is pinned in the configuration profile. Wen adds the `egressProxyUrl` key to the `com.anthropic.claudefordesktop` payload, with the proxy URL as a string:

```xml
<key>egressProxyUrl</key>
<string>http://proxy.example.com:8080</string>
```

The address must start with `http://` or `https://` and carry no user name or password. Wen deploys the profile with MDM and has users quit and reopen Claude Desktop, which reads the key once at launch. The Macs need Claude Desktop 1.44121.1 or later. From then on the app, the Claude Code agent, and the sandboxed shell that runs the agent's commands all use that proxy.